Hannah runs payroll for a family construction firm. Her Gmail labeling script starts up, yet not one message gets tagged, even though she can see a pile of bills from two months ago in her inbox.

When the Accounting Email Listener, the Python script in the email-agent demo of anthropics/claude-agent-sdk-demos, applies its 'finance' label to nothing, there are three things to check. First, the emails have to contain the keywords that the listener looks for, which are in the `ACCOUNTING_KEYWORDS` list in `accounting_email_listener.py`. Second, the Gmail API permissions should be verified. Third, the search time window defaults to the last 7 days. Hannah's two-month-old bills fall outside that default window, so it is a likely explanation in her case.